**Lecture notes: settings levels and Bundles in Claude Tag**

Start from what Slack users see. A person mentions Claude in a channel, and Claude writes its answer in the thread, as a teammate would. That product is Claude Tag. The Claude Tag API, a beta for Claude Enterprise organizations only, moves the configuring and auditing of those channels from a person to the organization's own systems. It pays off when, for instance, every new project opens a channel where Claude needs different instructions.

*Behavior comes from three levels.* At the top sit the organization's Slack defaults, kept in claude.ai. Each Slack workspace inherits from the defaults, and each channel inherits from its workspace. No single rule governs how values travel down, because each setting has its own inheritance rule. Two cases show the difference:

- Instructions accumulate. Text stored on a channel adds to its workspace's instructions.
- The on/off state can differ by level. A workspace may keep Claude off while one of its channels turns Claude on.

*Tool access comes from Bundles.* A Claude Tag Bundle is a named set of access to your tools. The API attaches a Bundle at one of the two lower levels, meaning a workspace or a channel.

*Bundles are editable too.* Beyond attaching a Bundle, the API changes five things in it:

1. its instructions
2. its GitHub repositories
3. the plugins it loads
4. its service credentials
5. the domains it allows or blocks

Instructions therefore appear in more than one place: workspaces and channels store them as a setting, and a Bundle has instructions of its own.